**Finding out how Anthropic frames child safety**

Priya leads product at a small tutoring company and is about to start a project on Anthropic's API. Before she commits, she wants to know whether Anthropic has made public promises about protecting children, and where she can check what it has done about them.

Anthropic describes its approach to child safety as Safety by Design. It has signed the Safety by Design principles for generative AI from Thorn and All Tech Is Human. Those principles address the prevention of child sexual abuse across the develop, deploy and maintain phases of an AI product. For follow-through, Priya should look at Anthropic's Transparency Hub, which is where the company reports its progress on these principles. The signed principles tell her what Anthropic committed to, and the Transparency Hub tells her how far along it is.